Zero data retention eligibility (with restrictions for Covered Models) and HIPAA ineligibility are the data handling terms for Claude's web fetch tool, which retrieves webpages and PDF documents. They are stated for one applicable endpoint, `/v1/messages` with the `web_fetch` tool. This Python SDK call to `claude-opus-5-6` is a Messages API request of that kind:

```python
import anthropic

client = anthropic.Anthropic()

response = client.messages.create(
    model="claude-opus-5-6",
    max_tokens=4096,
    messages=[
        {"role": "user", "content": "Summarize https://example.com/article"}
    ],
    tools=[{"type": "web_fetch_20250910", "name": "web_fetch"}],
)
print(response)
```